**Single sign-on `audiences` and agents' tokens**

`audiences`, found in the `auth.issuers` entry of a self-hosted Claude Managed Agents deployment, matter when one authorization server issues both the deployment's single sign-on tokens and the tokens that agents get from workload authorization grants. The administrator obtains those values and keeps them out of agents' tokens. If they were included, an MCP server could call the deployment's API.